Suppose a Claude API conversation has two turns, the first has been summarized, the second was held back, and the user now asks something new. The request that continues the conversation opens with the compaction block returned for turn one, then repeats turn two exactly as it was, and closes with the fresh `user` message. Block, kept turns, new message is the sequence that keep-tail compaction, a beta pattern on Claude Platform, uses.